The network team at a furniture manufacturer can approve only so many firewall tickets before Friday's pilot, and Aisha wants to know which entry can wait without stopping her planners from using Claude in Excel. On the Claude for M365 add-in's allowlist, the domain marked optional is `o1158394.ingest.us.sentry.io`.

That domain handles crash and error reporting. Blocking it degrades diagnostics only, so Aisha can postpone its ticket and still run the pilot, accepting weaker diagnostics until it is opened. The status is the same in both configurations of the add-in: the Anthropic API (1P) setup, where users sign in with Claude accounts and inference goes to `api.anthropic.com`, and the third-party (3P) setup, where users sign in with Microsoft Entra ID and inference goes to an LLM gateway, Amazon Bedrock, Vertex AI, or Microsoft Foundry.